Two unrelated code changes arrive in one task, and neither a reviewer nor a test writer is meant to make a change. A lead agent in a Claude Managed Agents (beta) multiagent session can hand one change to a copy of itself, which works in a separate thread. The lead's `description` can mention this, as in "A copy can be spawned to own one independent change." What permits the copy is `{"type": "self"}`, added beside the specialist IDs in the `subagents` roster of the lead's `multiagent` config. In Python, where `reviewer` and `test_writer` are existing agents:

```python
"predefined_agents": [reviewer.id, test_writer.id, {"type": "self"}]
```